**Where the three AWS credential values go**

An access key ID, a secret access key and a session token all appear in Anthropic's sample curl request for streaming Claude Managed Agents session events on Amazon Bedrock, a beta endpoint named Stream Events. The key ID and the secret form a pair, ID first, and curl receives that pair through `--user` while `--aws-sigv4` turns on AWS Signature Version 4 signing. The session token is not part of the pair. It travels as an HTTP header, whose name is `x-amz-security-token`.

```bash
--aws-sigv4 "aws:amz:$AWS_REGION:bedrock" \
--user "$AWS_ACCESS_KEY_ID:$AWS_SECRET_ACCESS_KEY" \
-H "x-amz-security-token: $AWS_SESSION_TOKEN"
```